**Every piece of grader feedback I print starts with "An independent grader found" and ends with "Please revise your work". Did my rubric cause that, and can I drop it?**

Your rubric didn't cause it. With Outcomes in Claude Managed Agents (beta), the server wraps the grader's `explanation` on each `span.outcome_evaluation_end` event in boilerplate: that opening, a per-criterion marker of "(met)", "(partially met)" or "(not met)", and that trailer. The Claude Cookbook removes the wrapper and trailer in Python with `re.sub` before display:

```python
import re

def render_feedback(fb: str):
    s = re.sub(
        r"^An independent grader found.*?:\n\n- .*?\((?:partially |not )?met\): ",
        "",
        fb,
        count=1,
        flags=re.S,
    )
    s = re.sub(r"\n\nPlease revise your work.*$", "", s, flags=re.S)
    print(s)
```

Call it as `render_feedback(ev.explanation)`. The first substitution uses `count=1` and is anchored to the start, so it removes the opening through the first criterion marker.